`morning-plant-pulse`, the overnight reporting skill in the Claude for Manufacturing plugin, is idempotent. A re-run for the same production day overwrites that day's record by its key and updates the same dashboard, adding neither a second record nor a second page. The reason given is that somebody will re-run it, after a late export lands or because the first run was mistrusted, and two reports for one day make the meeting argue about which is right.